**Q: My org may not have session streaming. I assume the Chat SDK × Managed Agents quickstart still works, just with whole messages instead of live typing?**

That's right. If an organization lacks session streaming, or the installed `@anthropic-ai/sdk` version lacks `event_deltas` (the query param that requests preview text fragments), the quickstart's event loop sees only buffered `agent.message` events. It posts each one whole.

No separate fallback implementation exists for this. The same loop handles both situations, so the entire pre-streaming behavior is preserved as a degraded path rather than as a second code path. The quickstart states the rule as "No previews must mean no change."